Marcus wants Claude to add charting to a weather dashboard. The job means downloading a package the project doesn't use yet and pulling sample readings from a public feed. He knows the remote environment is locked down and suspects the work will stall at the first download.

Claude Code cloud sessions run each task in an isolated virtual machine whose security controls include restricted network access, but the amount of access is adjustable. If a task requires the network, for example to install packages or fetch data, Marcus can configure the level of internet access that the environment has. For the dashboard task, he thinks through what Claude must reach, the package and the feed, and sets the environment's internet access level to suit that before handing over the work.